**MCP Apps extend the traditional tool pattern**

MCP Apps build on how Model Context Protocol (MCP) tools already work. A traditional MCP tool returns text, images, resources or structured data, and the host, meaning the application showing the conversation, displays that output as part of the chat. MCP Apps add one thing to this pattern: a tool may declare a reference to an interactive UI in its tool description. The host then renders that UI in place.